An organization that switched Claude Code dynamic workflows off may still see them running in sessions where `ANTHROPIC_BASE_URL` points at an LLM gateway. That gap exists when the only control used was the admin page toggle or server-managed settings. The two organization-wide ways to turn the feature off are that toggle, found at https://claude.ai/admin-settings/claude-code, and the managed settings entry `"disableWorkflows": true`.